A developer wiring a transit-alerts bot to the Claude API gets strange results from curl: an empty response, or an HTTP/2 protocol error. Her header is built from `$(ant auth print-credentials)`, using the `ant` CLI with no flags.

Run bare, that command prints the entire credentials JSON, and the whole blob lands in the `Authorization` header, which produces exactly those symptoms. Headers need the bare OAuth token, and `--access-token` prints it:

```sh
-H "Authorization: Bearer $(ant auth print-credentials --access-token)"
```

She also has `ANTHROPIC_API_KEY` exported and worries that it could change what is printed. It won't. `--access-token` always reads the named profile, or else the active one (a profile is a stored `ant` login), and a set API key doesn't override credential printing.